For a weekly operations review, a site reliability engineer needs two things from Sentry: a line showing errors hour by hour, and a single total for the headline. The Sentry API reference in the sentry-api skill of Anthropic's claude-tag-plugins repository has a separate endpoint for each. `events-stats/` returns time-series data. It takes the same parameters as the Discover query at `/api/0/organizations/{org}/events/` (such as `query`, `project`, `environment` and `statsPeriod`), plus `interval` and `yAxis`, a repeatable aggregate. `events-meta/` only counts matching events.

```
GET /api/0/organizations/{org}/events-stats/
GET /api/0/organizations/{org}/events-meta/
```

The second call returns `{"count": N}`, which gives the headline number directly, while the first supplies the points for the chart.